The Admin API attach request, which sets a workspace to use customer-owned storage under Enterprise Frontier Safeguards (EFS, a Claude Platform beta), causes Anthropic to check the bucket again. For an Amazon S3 bucket, that check covers the default encryption key. If the key changed after the bucket was activated and no workspace uses the bucket yet, Anthropic refuses the attach, even though activation succeeded earlier.